**Can extra keys buy more throughput?**

*We keep hitting the request limit on the Claude Enterprise Analytics API. My plan is to create a separate key for each job so that each gets its own allowance. That works, right?*

It won't help. Rate limits on the Claude Enterprise Analytics API apply to the organization, not to each key, so all of your Analytics API keys draw on one allowance. The default is 60 requests per minute, counted across all endpoints in this API. A job reading user activity and another reading cost reports therefore share those 60 requests.

If the default is too low for your use case, contact your Anthropic account team to discuss adjusting the limit.